**Q: Appointment Booking for GoHighLevel plugin: which connector, and what host?**

The connector is named Makebox Ghl, and it connects to `mcp.makebox.ai`. It appears first under "What's included" on the Claude marketplace page for Appointment Booking for GoHighLevel, a MakeBox plugin for viewing a GoHighLevel calendar and for booking, moving or cancelling appointments after the user approves. Makebox Ghl is the only connector shown there. The other included items are eight skills, such as `book-appointment` and `show-schedule`, each of which is a named task with a description of what it does and when to use it.